An academic support tutor is helping a student who has a stack of old Contracts finals and this term's syllabus. Some heavily tested topics have shrunk in this year's course, and the student can't tell which ones still matter.

The law-student plugin in Anthropic's claude-for-legal repository has an exam-forecast skill whose template sets history beside the present course in one table, under the heading "Subject weighting (historical)":

```markdown
| Topic | Past exam weight (avg) | In current syllabus? | Forecast weight |
|---|---|---|---|
| [topic 1] | [%] | [yes/partial/no] | [heavier / stable / lighter] |
```

Each row gives a topic's average share of past exams, then says whether the current syllabus covers it (yes, partial or no), then assigns a forecast weight of heavier, stable or lighter. The tutor can read across a row to compare what was tested before with what is being taught now.